To see what a strategy such as delaying Social Security to 70 does to a financial plan, a user can switch it on or off and observe how the probability distribution moves. Return, inflation and spending assumptions are adjustable in the same place. The tool that offers these controls is the interactive scenario explorer, which Claude Opus 5.5 creates as part of its analysis of the plan.